**The client can't open the link**

An IT administrator at a marketing agency gets a ticket: an account manager sent a client the link to a deck made in Claude, and the client, who works at another company, can't get in. The agency is on Claude's Team plan.

This is the default behavior. The deck is an artifact, an output created with Claude, and on Team and Enterprise plans artifact links stay inside the organization by default. Sharing outside it, the "anyone with the link" option, is available only after an Owner or Primary Owner turns on External sharing in Organization settings > Artifacts.

If the administrator holds neither role, the request goes to someone who does. The client also needs a Claude account to open a shared artifact. Exporting the deck to .pptx or .pdf is another route.